`response.content[0].text`, written directly against a response from the Claude API TypeScript SDK, triggers a TypeScript error. The array's type is `ContentBlock[]`, and `ContentBlock` is a discriminated union, meaning a set of block shapes told apart by their `.type` property. Until code checks `.type`, TypeScript does not allow access to `.text`. A comparison with `"text"` narrows the block and makes the property available.

```typescript
for (const block of response.content) {
  if (block.type === "text") {
    console.log(block.text); // allowed after narrowing
  }
}
```